**Q: How many results does the Slack plugin's `find-discussions` command return, and what is it supposed to do when the search turns up nothing?**

The cap is the top 5-10 most relevant discussions. The `find-discussions` command, which searches Slack channels for conversations on a topic as part of the partner-built Slack plugin in Anthropic's knowledge-work-plugins repository, sets that limit "to keep results manageable." Even a heavily discussed topic should yield a short list.

The command's final step handles the empty case. If no results are found, Claude is told to suggest alternative search terms or broader queries that you could try, which gives you other wordings to search with next.